**Decision guide: what a Windows session may read in the user profile**

This guide is for Anthropic Sandbox Runtime on Windows (alpha) with a profile grant recorded, which is the read access that the sandbox group holds on parts of the user profile. Exclusions are the paths left out of that grant.

**Should one session see none of the profile?** Set `denyRead: ['~']` in its `filesystem` settings. The entire profile becomes unreadable for that session alone, and the next session that omits the setting reads it again.

**Does the session want a path near an exclusion?** Find its position in this table.

| The path is | a protected path | the temporary directory |
| --- | --- | --- |
| the excluded path itself | refused | refused |
| inside it | refused | allowed |
| above it | refused | refused |

Only a path inside the temporary directory passes. Parent directories are refused because a grant is inherited downward: if the excluded store were created again under a granted parent, it would carry that grant.

**Must sessions read a protected store anyway?** Configuration cannot arrange this. The program that embeds the library has to name the path in its own call:

```js
SandboxManager.initialize(config, askCallback, false, { dangerouslyAllowReadOfProfileExclusions: [path] })
```

After that, an `allowRead` path is admitted when it is the protected path or lies within it.

**Must sessions write there, or be granted a parent directory?** `dangerouslyAllowReadOfProfileExclusions` does not help. It covers reading only, never admits a write root, and never admits a path above an exclusion.